An immuno-oncology researcher wants to pull the same structures that a design tool used as positive examples, so she can examine them herself.

Binder Gauntlet's back-test against PD-L1, in `backtests.md` of Anthropic's anthropics/life-sciences repository, took its known binders in other formats from public entries. One is the single-domain antibody KN035 (PDB 5JDS, chain B, tags removed), the PD-L1-binding domain of envafolimab. Four are antibody variable regions (Fv), taken from their PD-L1 co-crystal entries: atezolizumab (5X8L), durvalumab (5X8M), avelumab (5GRJ) and BMS-936559 (5GGT), checked against the INN sequence where ChEMBL holds one (CHEMBL3707227, CHEMBL3301587). Two are de novo binders published by Gainza et al. in *Nature* in 2023: DBL1_03 (PDB 7XYQ, chain B) and DBL2_02 (PDB 7XAD, chain C). With those identifiers she can fetch each entry.